**Briefing: browser limits on backgrounds and screen sharing in the Zoom Video SDK for Web**

Browser support in the Zoom Video SDK for Web varies by feature, according to the video-sdk/web skill of the partner-built Zoom plugin in Anthropic's knowledge-work-plugins repository.

| Feature | Chrome | Firefox | Safari | Edge |
|---|---|---|---|---|
| Video | 80+ | 75+ | 14+ | 80+ |
| Audio | 80+ | 75+ | 14+ | 80+ |
| Screen share | 80+ | 75+ | 15+ | 80+ |
| Virtual background | 80+ | 90+ | Not supported | 80+ |

Chrome and Edge have one minimum, version 80, for all four features. Firefox needs a later version for virtual background than for the rest. Safari has the most conditions: it lacks virtual background, and its screen sharing requires macOS 15+.

For backgrounds, the skill's instruction is always to test support before making a change. The media stream, `stream`, comes from `client.getMediaStream()`.

```javascript
if (stream.isSupportVirtualBackground()) {
  await stream.updateVirtualBackgroundImage('blur');
}
```

Passing an image URL instead of `'blur'` sets a custom background, and passing `undefined` removes the virtual background.

Screen sharing has a sending side and a receiving side. The sender calls `stream.startShareScreen(canvas)` and later `stream.stopShareScreen()`. The viewer listens for the `active-share-change` event, calls `stream.startShareView(canvas, payload.userId)` when `payload.state === 'Active'`, and calls `stream.stopShareView()` for any other state.